**Serving one part of a long manual on request**

An agent on the Claude API can be handed a single part of a Markdown document rather than all of it. The code finds the `##` and `###` headings, compares the query with each heading's number or title keyword, and returns the text up to the next heading of the same or higher level. Unmatched queries get the top-level headings. The Claude Cookbook's Cost Optimization example implements this in Python for its `read_manual` handler, with `POLICY_MANUAL` holding the manual text.

```python
def _manual_section(query):
    q = str(query).lower().replace("section", "").strip(" .:#")
    lines = POLICY_MANUAL.split("\n")
    heads = [
        (i, len(ln) - len(ln.lstrip("#")), ln.lstrip("# ").removeprefix("Section "))
        for i, ln in enumerate(lines)
        if ln.startswith(("## ", "### "))
    ]
    for k, (i, level, head) in enumerate(heads):
        num, title = head.replace(":", "").split(" ", 1)
        if q and (q == num or q in title.lower()):
            end = next((j for j, lv, _ in heads[k + 1 :] if lv <= level), len(lines))
            return "\n".join(lines[i:end])
    return "No matching section. Contents:\n" + "\n".join(h for _, lv, h in heads if lv == 2)
```